**How can I tell a plateau from slow improvement?**

*Four rounds of prompt edits on my Claude app, each headline number slightly above the last. A coworker says we're stuck. Who's right?*

Look at the intervals, not the point estimates. If they overlap across several rounds in a row, the score hasn't moved beyond noise, and your coworker is likely right even though the figures appear to climb. Another round of content edits is then the wrong next move. Sort the remaining failures by root cause first: past the easy fixes, failures increasingly come from the grader, the harness, the structure of what you're tuning or plain variance, and content changes can't shift those.